**Questions and answers for new Claude Buddy owners**

These answers apply to a Cardputer-Adv provisioned by the m5-onboard skill from the cwc-makers plugin, with the Claude Buddy app bundle installed over UIFlow 2.0 firmware.

*Does the device have to stay plugged in?*
No. After `m5-onboard go` ends at the `DONE` banner, the board works by itself on an internal LiPo battery. USB-C charges it, and one slide switch on the right edge turns it on and off.

*How does Claude Buddy connect to Claude Desktop?*
It uses BLE (Bluetooth Low Energy). Developer Tools must be turned on first, through Help → Troubleshooting → Enable Developer Tools. That setting is made once and persists across launches. The connection itself is under Developer menu → Hardware Buddy → Connect.

*The screen says WiFi failed. Will pairing still work?*
Yes. BLE works regardless of WiFi state because the link to Claude.app is local. The message comes from the bundle's `main.py`, which makes a best-effort attempt to join the event network `cardputer` at each boot and moves on to the launcher either way.

*How do I return to the stock UIFlow launcher?*
Run two commands in the device REPL, the interactive MicroPython prompt:

```python
os.remove('/flash/main.py')
machine.reset()
```

UIFlow's own launcher takes over at the next boot.

*Should I restore `boot_uiflow.py` as well?*
No such backup exists for this bundle. It places only a `main.py` at `/flash/` and does not replace `boot.py`, so the stock file remains as it was.

*What if I want the firmware reset too?*
Re-run the skill without `--apps` to start completely fresh.